**Q: If I re-pull last month's Chat and Cowork unified numbers once the session change finishes rolling out, will the history come back restated under one consistent definition?**

No. When the Claude Enterprise Analytics API introduced its new session rule on November 20, 2026, activity from before the change reached a chat was not recounted. Fetching those days again won't convert them to the new per-UTC-day definition.

You also can't sort it out yourself from the response, because the API did not show which rule a chat followed. The change arrived gradually, with existing chats possibly changing later than new ones, so data from the rollout period can mix both rules. Annotate that period in your reports.